**Q: I live in Brazil. Has Anthropic's Privacy Policy said how it handles transfers of data out of the country?**

Yes. Effective December 17, 2024, Anthropic expanded the part of its Privacy Policy called Supplemental Disclosures for Residents of Brazil to reflect its use of Standard Contractual Clauses (SCCs) for international data transfers outside of Brazil. At that time the Brazil disclosures were Section 12. The section number to check has since changed, because effective January 12, 2026, Anthropic consolidated its regional supplemental disclosures under Section 11 of the Privacy Policy.